Before Claude's tool queries can reach Wolfram Alpha, the application needs a Wolfram Alpha credential, which goes into each request URL as the `appid` value. Getting one costs nothing: sign up, then create a new App ID for the project. The Claude Cookbook's Python recipe for the Wolfram Alpha LLM API (April 3, 2024) keeps it in a constant named `WOLFRAM_APP_ID`, shipped with the stand-in text `"YOUR_APP_ID"` where your own value belongs.

```python
WOLFRAM_APP_ID = "YOUR_APP_ID"  # put your real AppID here
url = f"https://www.wolframalpha.com/api/v1/llm-api?input={encoded_query}&appid={WOLFRAM_APP_ID}"
```